# Documents and presentations in the unified Claude experience

When chat and Claude Cowork share one conversation, an arrangement called the unified Claude experience, a request for a deck or a document can end in two kinds of result. Pro, Max, and Ultra plans offer this experience, as do Team and Enterprise plans where **Chat and Cowork unified** is turned on.

The first kind is a file to download. A request such as "Turn this analysis into a 10-slide PowerPoint deck I can present on Monday" leads Claude to build the slides from the analysis and supply a file that opens in PowerPoint. Documents and spreadsheets with working formulas can be created the same way. These files sit next to the conversation, and you may download them or ask Claude for changes.

The second kind is a deck or doc intended for sharing. Claude Slides makes presentations that you can edit and present inside Claude, with export to PowerPoint or PDF when you need a copy elsewhere. Claude Docs is for writing a document together with Claude and your team in real time.

PowerPoint is therefore reachable by two paths: ask for a downloadable presentation file, or build the deck in Claude Slides and export it. Presenting from within Claude, or exporting to PDF, points to Claude Slides. Live co-writing with colleagues points to Claude Docs.

For anything made with Claude Slides, Claude Docs, or Claude Design (the product for visuals, mockups, prototypes, and one-pagers), revision works in either of two ways. You can edit the result by hand, or describe the change and let Claude make it. The finished piece can then be shared through a link or exported.